**New to this. What does a Claude Code subagent file actually look like?**

It is a Markdown file with two parts. At the top, YAML frontmatter between `---` markers holds the subagent's metadata and configuration. Everything after the closing `---` is Markdown that becomes the system prompt, the instructions that guide the subagent's behavior.

Here is `.claude/agents/code-reviewer.md`:

```markdown
---
name: code-reviewer
description: Reviews code for quality and best practices
tools: Read, Glob, Grep
model: sonnet
---

You are a code reviewer. When invoked, analyze the code and provide
specific, actionable feedback on quality, security, and best practices.
```

In this example the frontmatter names the subagent, describes when Claude should delegate to it, lists the tools it can use, and picks its model. The two lines at the bottom are its system prompt.